To get a declined request answered by a second Claude model within the same API call, a developer first opts in to a beta. Such opt-ins, called beta headers, unlock experimental features and new model capabilities ahead of the standard API. The feature here is server-side fallback on the Messages API, and its header value is either `server-side-fallback-2026-07-01` or `server-side-fallback-2026-06-01`. The Anthropic Python SDK takes the value in `betas`:

```python
client = anthropic.Anthropic()

response = client.beta.messages.create(
    model="claude-sonnet-5-6",
    max_tokens=1024,
    fallbacks="default",
    messages=[
        {"role": "user", "content": "How do I prevent buffer overflows in C?"}
    ],
    betas=["server-side-fallback-2026-07-01"],
)
print(response.model)
```